**Zoom dashboard scopes are read scopes with a suffix**

Reading is the only action that appears among the granular OAuth scopes listed for Zoom's account dashboard endpoints. Write, update and delete variants are absent from the Dashboards table, and so are bare scopes with no suffix at the end. What the table does give each endpoint is a pair of scopes, one ending in `:admin` and one ending in `:master`, both built on `dashboard:read:<resource>`. This Dashboards table belongs to the Zoom Account part of `granular-scopes.md`, the scopes reference in the partner-built Zoom plugin in Anthropic's knowledge-work-plugins repository.